**Q: I'm fairly new to versioning here. How does the version number of my Anthropic SDK relate to a dated API version like `2026-10-21`?**

The link runs through the SDK's major version, the first number in a version string such as `2.25.0`. Every major version of an Anthropic client SDK sends a single API version by default. Releases within that major version share the same default, so the supported way to move to a newer API version, `2026-10-21` for example, is to upgrade to a new major version of the SDK. This rule applies across the client SDKs for Python, TypeScript, C#, Go, Java, PHP, Ruby, and Rust (beta).